**Putting a new token into an existing Kubernetes Secret**

When Claude Code's self-hosted Agent Proxy runs in Kubernetes and its token must change, reuse the original `kubectl create secret generic` command in your own Bash terminal with an addition:

```bash
read -rs TOKEN && [ -n "$TOKEN" ] && printf 'Bearer %s' "$TOKEN" \
  | kubectl --context '<context>' -n '<namespace>' create secret generic example-api-token --from-file=example-api-token=/dev/stdin --dry-run=client -o yaml \
  | kubectl --context '<context>' -n '<namespace>' replace -f -; unset TOKEN
```

Both `kubectl` calls name the proxy's cluster context and namespace, and `; unset TOKEN` stays last. The rotation pieces are `--dry-run=client -o yaml` and the pipe into `kubectl replace -f -`.